A developer writing a test harness wants to open access to one more website partway through a long test run, without stopping the run and starting over.

Anthropic's Sandbox Runtime (srt) supports this with `--control-fd <fd>`, which reads config updates while the command runs from a file descriptor that the caller has already opened.

```bash
# fd 3 is the read end of a pipe the caller writes lines to
srt --control-fd 3 -- npm test
```

The harness writes one JSON object per line, in the same shape as the settings file:

```json
{"filesystem": {"denyRead": [], "allowWrite": ["."], "denyWrite": ["~/sensitive-folder"]}, "network": {"allowedDomains": ["example.com"], "deniedDomains": []}}
```

Every line replaces the whole config and is validated against the same schema as the file. It is a complete config, not a patch: `network` and `filesystem` are required, and any key the line leaves out goes back to its default. The harness therefore repeats every setting it wants kept.